Devon, a designer, has asked Claude for help building an image-editing add-on for Claude Code. He dreads getting a wall of twenty questions before anything happens.

The skill-development skill in the plugin-dev plugin addresses this worry. While collecting usage examples for a new skill (a SKILL.md file plus optional resources), it tells Claude not to put too many questions into one message, so that users are not overwhelmed. Claude should open with the most important questions and follow up as needed.

For an image-editor skill, the suggested questions cover what functionality to support, such as editing or rotating, and examples of how the skill would be used. One is worded exactly: "What would a user say that should trigger this skill?" Devon's answers might be phrases like "Rotate this image."